**Deadline reminders in a Claude Enterprise domain claim**

The migration reminder in a Claude Enterprise domain claim arrives in two places: by email and in the product. It goes to members who hold a personal Claude account on the claimed email domain, and it states their deadline for moving into the organization. That deadline is the close of the 30-day migration window, after which a member who has not chosen receives a fresh account by default.